Zocks is an AI assistant made for financial advisors. It is listed on the Claude Marketplace, where its category label reads "AI Platform for Financial Services" and it is marked as powered by Claude. By Zocks's own count, it is trusted by 5,000+ firms. The product is pitched as a way to automate a firm's operational work and grow its business with AI built for financial services.